**Parent of the `anthropic.session.turn` span**

`anthropic.session.turn` is the OpenTelemetry span that the Claude API emits for one turn of a Claude Managed Agents session. The API parents each turn under the request that started it. If the session was created with `initial_events` (events passed to `sessions.create` so the first turn starts immediately), the first turn span sits under `anthropic.sessions.create`. Without `initial_events`, it sits under the first `sessions.events.send` instead. Turn spans are API spans, available on the Claude API only through a Console destination, and the tracing is in beta, so names can change between versions.